A marketing coordinator at a small furniture retailer has numbers scattered across several apps, and she wants Claude to help her make sense of them. Her question is whether anything can bring that outside data within Claude's reach.

Coupler.io is one answer. It appears in the Claude plugin marketplace on claude.com, where it is described in one line: "Connect data from hundreds of data sources and apps to analyze it with Claude." That description covers the two halves of her problem. Coupler.io does the connecting, across hundreds of data sources and apps, and Claude is where the analysis happens.

To start, she opens the Coupler.io page at https://claude.com/marketplace/plugins/coupler-io-578a0a and selects "Add to Claude," a link that opens in a new tab.